"I already know which framework I'm using. I need to write the agent and get it running on DataRobot." That is the position of a freelance developer who has been hired to deliver a research assistant agent written with LangGraph.

The skill aimed at this job is `datarobot-agent-assist-build`, part of the DataRobot Agent Skills plugin in the Claude marketplace. Its description says to use it when the user wants to design, build, code, or deploy an AI agent on DataRobot. It also applies when the user mentions particular terms, among them `agent_spec.md`, dress rehearsal, the DataRobot agent template, LangGraph, CrewAI, LlamaIndex, and NAT.

A request such as "build my LangGraph agent from the DataRobot agent template and deploy it" states two of the listed goals and uses two of the listed terms. Had the client asked for CrewAI or LlamaIndex, the same skill would be the match.